Removing an install is one way to make room for a new certificate authority (CA) on a Claude Enterprise MCP tunnel, which holds at most two. Choose the install whose CA has expired or will expire first, and remove any hosts you added to it beforehand. If the other CA needs no replacement, add the install again and stop there. Otherwise, wait until the replacement procedure's last step is finished before adding it. A revoked CA must not be reused when you add the install back.